**In the code-modernization plugin's rule review, "Wrong" is only for cases where the agent misread the code, isn't it? So if the code really does something we hate, I should pick "Right"?**

No. In the `modernize-review` command of this Claude Code plugin, the option is labelled **Wrong, or not wanted**, and it covers both cases: the rule misdescribes the code, or the code does this today but should not. **Right** means the rule is correct and also wanted. **Not sure** means the rule needs a discussion.

You can also type a note instead of choosing an option, stating what is right or the question that needs answering, and the note is kept in your words. The review stops whenever you tell it to.